**Writing an IPv6 address for the Claude Code sandbox**

An ambiguously spelled IPv6 address in a sandbox network domain list is enforced fail-closed, a behavior that Claude Code introduced in version 2.1.229 on August 12, 2026. Running `/doctor` flags such entries. The form adopted in that release wraps the IPv6 literal in square brackets, as in `[::1]:443`.